# What an admin tells developers about Claude Code

Anthropic's Claude Code communications kit, written for admins who roll Claude Code out to a team, ends with a quick reference. This third part holds one-line Slack replies to the questions developers ask most, prompt templates for everyday tasks, and a directory of links. Three of the prepared replies explain what the tool is, where it runs and what happens to the code.

The first distinction concerns Copilot. Copilot autocompletes lines. Claude Code is an agent, which means that it reads files, runs commands and makes edits across several files.

The second point is the editor. Developers who work in VS Code can use the Claude Code extension for it, and JetBrains users have a plugin. Both embed the same features in the editor.

The third reply answers "Where does my code go?" Claude Code runs on the developer's own machine and sends context to Anthropic's API for inference, the step in which the model produces its answer. No third-party servers are involved. Under the Enterprise plan, code and prompts aren't used to train models; that statement is tied to the Enterprise plan, so an admin should keep the plan name in the reply.

Developers who want structured learning can be sent to "Claude Code in Action", a free course at anthropic.skilljar.com/claude-code-in-action.

One caution covers all of this material. Claude Code ships frequently, so an admin should check any version-specific detail against code.claude.com/docs before distributing it internally.